**How a NuGet author passes ownership verification**

An author who publishes a Model Context Protocol (MCP) server on NuGet proves ownership by writing the server name into the package README. That name has to be the same one set in `server.json`, such as `io.github.username/azure-devops-mcp`, and it can be concealed in a comment. What the MCP Registry, a preview service, detects is the name preceded by `mcp-name:`. The token belongs on its own line or inside a comment, not directly against punctuation.

```markdown
<!-- mcp-name: io.github.username/azure-devops-mcp -->
```